A developer at a catering marketplace copied every header from a working request into the login setup for Claude. The list includes `Host`, `Connection`, `Proxy-Authorization`, and both `Authorization` and `authorization`.

A `bearer` credential, the Claude Tag Bundle credential type that adds HTTP headers to Claude's request, has naming rules that this list breaks. The Claude Tag API (beta, Claude Enterprise organizations only) ignores case in header names and allows each name once per credential, so the two spellings of `Authorization` count as a repeat.

Some headers can't be set by the credential at all: `Connection`, `Content-Length`, `Host`, `Keep-Alive`, `TE`, `Trailer`, `Transfer-Encoding`, `Upgrade`, and every header beginning with `Proxy-`. The developer removes `Host`, `Connection` and `Proxy-Authorization`, keeps one `Authorization` entry, and sends the shortened `headers` list.